**Can I control how much effort my Claude Managed Agents agent uses, or is that only a per-request thing?**

*I'm defining an agent in Claude Managed Agents and want its effort level fixed as part of the agent itself. Where would that go?*

It goes on the agent's model configuration. Since July 22, 2026, Claude Managed Agents has accepted an `effort` level there. When you create the agent, place `effort` inside the `model` object, so the level becomes part of how that agent's model is configured. The detail to get right is the nesting: `effort` is a field of `model` in the create-agent request.